The google-docs-accessibility-and-export skill is one of the 12 skills in Google Docs Skills - Automations.app, a Claude marketplace plugin made by Automations.app. As its listing describes it, the skill checks a Google Docs document for three things: readable structure, accessibility, and usable export. The export formats that the description names are PDF and DOCX.